$10 per 1,000 searches, plus standard token costs, was the price Anthropic announced on May 7, 2025 for letting Claude look up current information on the web. On that date the feature could be used with Claude 3.5 Haiku, the upgraded Claude 3.5 Sonnet, and Claude 3.7 Sonnet. The product carrying that price and model list was the web search tool on the Anthropic API.